Sofia copied Anthropic's example for accepting files from Claude into her contract-review service, and her editor immediately flagged three names as undefined. She searched the SDK for them before suspecting that she had missed an import.

No import is missing. In the samples for file uploads with the experimental MCP extension `io.modelcontextprotocol/files`, the developer writes these functions and defines them above the sample. In TypeScript they are `listTools`, `createTarget`, and `secondCall`. In Python they are `list_tools`, `create_target`, and `second_call`.

`createTarget` returns a signed URL, where the file is sent, and `requestState`, a string that the server creates and Claude sends back unchanged so that the second call can be matched to the upload request.

```ts
const { url, requestState } = await createTarget(params, ctx);
```

```python
url, request_state = await create_target(params, ctx)
```

The sign-in names (`signIn`, or `AUTH` and `TOKEN_VERIFIER` in Python) are also hers to define.